One governed route to systems, a transcript recorded for every run, and quality eval results on realistic business data: these three conditions mark the point at which an AI agent is ready for production. Evals here are the evaluations that test the agent's work. The definition comes from Alexander Bricken, who states it in Anthropic's article "Don't let infrastructure slow down your agent build."